The memory tool on the Claude API is a client-side tool. Claude's part is limited to requesting file operations, and the developer's application is what carries them out. As a result, memory lives entirely inside the application, and the developer decides through their own infrastructure where the data is kept and how it is stored. This division of work applies on all models that support the tool, meaning Claude 4 and later.